**Knowing when and for whom a posture was measured**

Anyone who saves a security posture result from the Claude Compliance API can tell its time and its subject from the response itself. One timestamp covers all the controls returned by `GET /v1/compliance/organizations/{organization_id}/security_posture`, and it is found in the top-level date-time string `evaluated_at`. The organization that the controls belong to is identified by its UUID in the top-level string `organization_id`.